**Database design question: what column type fits the user ID from signing in with Claude? Can I lowercase it or parse it as a UUID?**

Do neither. The identifier is the ID token's `sub` claim, and for signing in with Claude (a Beta Service) you treat it as an opaque, case-sensitive string of up to 255 ASCII characters. Store it unchanged, compare it with case preserved, and don't parse it.

`sub` is a stable identifier for the person's Claude account within your OAuth app. It's pairwise, which means every app receives a different `sub` for the same account. That includes your own other apps, so a value from one of them won't match the value in another.